Explain-to-me mode in the case-brief skill of the claude-for-legal law-student plugin follows the same scaffolded workflow as the skill's drill-me mode, with a softer tone. Claude walks the student through each part of the brief and offers structural prompts such as "a good holding is one sentence, yes/no + the rule". The student still writes the content. The skill states the limit directly: explain-to-me does not mean "write the brief for me."